The `error_code` inside `error.details` identifies an oversized transcript page in the Claude Compliance API when it equals `transcript_page_read_limit_exceeded`. Only the messages endpoint for local sessions (sessions on users' machines), `GET /v1/compliance/apps/sessions/local/{session_id}/messages`, returns it. In Python, with the response's HTTP status in `status` and its parsed JSON in `body`:

```python
error = body["error"]
code = (error.get("details") or {}).get("error_code")
page_too_large = status == 400 and code == "transcript_page_read_limit_exceeded"
```

Checking `error["type"]` alone is not enough, since other 400s also use `invalid_request_error`. The message text might be reworded.